Getting a key ARN for Claude Platform on AWS without the command line means working through screens in the AWS KMS console. You configure the key, label it with an alias like `anthropic-cmek`, pass through the administrative and usage permissions steps, edit the key policy, and click **Finish** at Review. The ARN is then copied by opening the key in **Customer managed keys**. Those screens make up the Create key wizard, used here for customer-managed encryption keys (CMEK).